Hourly is a reasonable interval for recurring checks of the signed log Anthropic keeps of Access Transparency events (the transparency log, in beta), and the gap between checks should never exceed a day. The job needs your organization UUID and a path for a state file, for example one named after the UUID under `/var/lib/axt-verify/`. The command your scheduler should invoke is the verifier's `run`:

```bash
axt-verify --org <org UUID> --state /var/lib/axt-verify/<org UUID>.state run
```